A 0% pass rate across all variants of a Claude eval (every model, prompt or configuration tried) points more often to a broken case than to a hard one. Each case should come with at least one gold answer, a reference solution that actually passes the grader. To spot-check a case that nobody passes, run that reference through the grader and see whether it is accepted.